A user who silently compares Claude's answer with what they already know, or who judges generated code by testing it, leaves no trace of that evaluation in the chat. A behavior shown only partly or arguably, or one overlapping with another, is also hard to record when the only labels are present and absent. Anthropic listed both blind spots, unexpressed behaviors and the yes-or-no labeling, as limitations of its February 2026 AI Fluency Index of Claude.ai conversations.